For Claude to have direct access to a Laravel application's structure and capabilities, an MCP server can be run through Artisan, using the following command:

```
php artisan boost:mcp
```

The server that this command runs belongs to Laravel Boost, the Laravel development toolkit listed as a plugin in the Claude marketplace. Its listing names `php artisan boost:mcp` as the way the plugin operates.